**Separating reading from deciding**

Rules engines have long been trustworthy decision makers, but they lacked a way to read policy like a policy person or content like a reviewer. The Claude Cookbook's content moderation design, described in "Content policy enforcement with Claude", fills that gap while leaving the decision with the engine. Policy reading goes to a Claude stage named the compiler, and content reading goes to a second Claude stage named the extractor. No other part of the pipeline uses Claude, and neither stage issues a verdict.